The OKX-Global-ATK-Simple plugin in the Claude marketplace lets users explore yields and terms for two groups of products on the OKX crypto exchange. The first group is structured products, namely Dual Investment. The second is earn offerings, which comprise flexible savings, on-chain staking and lending. The connector's access to OKX is read-only.